**Explaining the advisor tool's division of labor to my team**

*I have to present the Claude API advisor tool on Friday, and someone will ask whether the two models simply take turns writing the answer. What should I say?*

Say that the roles are unequal. In the advisor tool (beta, type `advisor_20260301`), the executor is the faster, lower-cost model set as the request's top-level `model`, and it does most of the token generation. The advisor is the higher-intelligence model set in the tool definition's `model` field, and it is consulted for planning, supplying strategic guidance mid-generation.

For a slide, use a database migration: `claude-haiku-5-5` as executor produces the bulk of the text and code, while `claude-opus-5-5` as advisor is consulted on the plan. Mention the rule too: an advisor less capable than the executor gets `400 invalid_request_error`.